A bicycle repair shop's diagnostic assistant handles bikes one after another in a single tool-using session. The mechanic presses "next bike" when a job is done, and the developer wants the conversation condensed at that moment, not whenever a token count happens to be reached.

The tool runner in Claude's TypeScript and Ruby SDKs lets the application choose when compaction, the summarizing of the conversation, happens. Call a method on the runner object from the button's handler.

In TypeScript:

```typescript
runner.compactBeforeNextTurn();
```

In Ruby:

```ruby
runner.compact_before_next_turn
```

This is the alternative to automatic compaction at a threshold, which uses the beta `compact-2026-01-12` with a `compact_20260112` edit and a trigger of at least 50,000 input tokens. The old client-side options, `compactionControl` and `compaction_control:`, are removed in the SDK versions for API version `2026-10-21`.